**Q: Say my question pulls back about ten results spread over email, chat and docs. What shape of answer does Anthropic's enterprise-search plugin ask Claude to write?**

Ten results land in the medium tier of the plugin's knowledge-synthesis skill, which covers 5-15 results. For this tier, the skill in Anthropic's knowledge-work-plugins repository tells Claude to start with an overall answer, then group the results by theme and summarize each group. After the themes come the key sources, meaning the top 3-5 most relevant ones, and a line stating how many items were found and across which sources. The skill's template is:

```
[Overall answer]

Theme 1: [summary of related results]
Theme 2: [summary of related results]

Key sources: [top 3-5 most relevant sources]
Full results: [count] items found across [sources]
```